When someone gets a Claude account through their university's partnership, the product behind it is Claude for Education. Anthropic classifies that product as commercial rather than consumer. Other commercial offerings include Claude for Work and the Anthropic API, while the Free, Pro and Max plans of Claude fall on the consumer side.